A cleanup report written by Sofia, an IT administrator at an engineering firm, flagged a busy team as removed. Her code treated any group not marked as live as gone.

The report reads `GET /v1/organizations/claude_code/managed_settings/rbac_groups` from the Claude Code Managed Settings API, which is in beta for Claude Enterprise organizations only. Each entry has `rbac_group_status`, which tells whether the group is still one of the organization's RBAC (role-based access control) Groups. It is an object rather than a plain string, and its `type` has three possible values. `active` means the group still is one of them, `deleted` means it is not, and `unknown` means this cannot be checked right now.

```json
"rbac_group_status": {
  "type": "unknown"
}
```

Sofia's report should flag only entries whose `type` is `deleted`, because `unknown` does not say that the group was removed.